**What counts toward the "input hygiene" line in a Claude API savings estimate?**

Three kinds of input count: reference material, tool schemas (the definitions of tools sent with a request) and oversized media. Input-hygiene levers cut cost by removing that content or deferring it, and the savings ceiling is the share of your input spend that goes to content those levers would remove or defer. Work it out by profiling what your requests contain and totaling the spend on those three categories. Input hygiene is one of the free wins, lowering what you pay without lowering output quality. Watch for overlap with prompt caching, since tokens you delete can't also be counted as cached.